**Q: With Clay added to Claude, can I just type a people search in ordinary English and see the answer in the chat?**

Yes. Clay's listing in the Claude marketplace illustrates this with a sample request: "Find VP-level finance leaders at Okta who joined in the last 6 months". That one sentence sets four criteria, namely a seniority level (VP), a function (finance), a company (Okta) and a time window for when the person joined (the last 6 months). For requests like this one, the listing says Clay will return results directly in your chat, so the answer appears in the same Claude conversation where you asked.